Network secrets, the Claude Code feature that stores an API key or token on a cloud environment so Claude can use it without seeing it, are generally available on four plans: Pro, Max, Ultra and Team. That availability applies to Anthropic-hosted Claude Code cloud environments. On the Enterprise plan, Owners can add network secrets.